The Payhawk plugin for Claude operates under the customer's existing controls, according to Payhawk's marketplace listing. The listing states that every action respects the organization's approval workflows, spend policies and roles. Writes are limited to what the user could already do in the Payhawk app. Sensitive actions ask for confirmation before they run.